`ANTHROPIC_API_KEY` is checked only after the server connection is made in the Python client from the 2026-07-28 Model Context Protocol (MCP) client tutorial. Because `main()` calls `connect_to_server` first, a client without the key still connects and lists the server's tools, which lets you check the connection first. It then prints instructions for setting the key and returns without starting the chat loop.

```python
await client.connect_to_server(sys.argv[1:])

api_key = os.getenv("ANTHROPIC_API_KEY")
if not api_key:
    print("\nNo ANTHROPIC_API_KEY found. To query these tools with Claude, set your API key:")
    print("  export ANTHROPIC_API_KEY=your-api-key-here")
    return

await client.chat_loop()
```